**Q: `session.append{door=compaction}` never fires in my Claude Code mod. If I drop the filter, will I get those rows?**

Not by default, when the built-in guard (`sec-default@builtin`) is loaded and the mod is one you installed as a user. On `session.append`, `door` is the kind of stored row that a hook is filtered to. A user's hook doesn't run when filtered to `door=attachment` (a message Claude Code adds for Claude), `door=hook-context` (context from a settings hook) or `door=compaction` (a compaction's summary and boundary). Those rows also don't reach a user's `session.append` hook that has no `door` filter, and `/plugin` shows no note in that unfiltered case. The guard loads with managed settings, `managed-mcp.json`, or a Team or Enterprise `/login`.